**How do I get Claude Code to start fresh without the earlier conversation?**

*I just finished one attempt at a feature and want to try a different approach with a clean slate.*

Type the `/clear` command:

```
/clear
```

In Claude Code, `/clear` clears the conversation history and resets the context. That suits your case, where the earlier attempt's discussion is no longer wanted. For the next attempt, share the files relevant to the feature again, since feeding in context is the first step of both the planning-first and test-driven workflows. Information meant to last belongs in CLAUDE.md, the project notes file that Claude reads automatically in future conversations.